**Q: I've always assumed that when the Claude Code terminal UI dies, it just drops you back to the shell with no explanation. Still true?**

That was the behavior before v2.1.236. In those versions, when the terminal interface hit an error it couldn't recover from, Claude Code exited without printing a message. From v2.1.236 on, it prints a line that names the error:

```text
Claude Code exited after an unrecoverable interface error (<error>).
```

The message covers both the classic and the fullscreen renderer. After this kind of exit, start Claude Code again, and run `claude --resume` in the same directory to pick the conversation back up.